# Maintenance procedure: editing the MCP tunnel proxy configuration

The proxy in an MCP tunnel stack (MCP tunnels on Claude Platform, research preview) decides which upstream server receives each request. Follow these steps when you change its `config.yaml`, for example to put an OAuth authorization server behind the tunnel.

1. **Add the entry as a map key.** Every upstream gets a name and a URL under `routes`. An authorization server sits beside the MCP server:

   ```yaml
   routes:
     mcp: http://your-mcp-server:8080
     auth: http://your-auth-server:8080
   ```

   Leading dashes would make this a YAML list, which the proxy can't load; it exits with `cannot unmarshal !!seq into map[string]string`.

2. **Find out where the new hostname resolves.** As SSRF protection, the proxy by default dials only RFC1918 addresses (`10.0.0.0/8`, `172.16.0.0/12`, `192.168.0.0/16`), over IPv4. An upstream outside those ranges yields `IP validation failed: <ip> is not a private address`. For a legitimate address, add the narrowest covering CIDR to `upstream.allowed_ips`. That setting replaces the default, so also list the private ranges your other upstream servers use. Avoid `0.0.0.0/0` outside local testing, since it disables SSRF protection entirely.

3. **Compare `tunnel_domain` with the tunnel detail page.** The two must be identical.

4. **Restart.** Run `docker compose restart mcp-proxy` on Compose, or `helm upgrade` on Helm.

5. **Read the proxy log.** A `no route for host` line points back to step 3 or step 4: either the domain differs from the assigned one, or the file changed without a restart.